`error.details.error_code` holds the code when a request to the IP allowlist endpoints of the Claude Admin API (beta) fails, and related fields sit next to it in `error.details`. Two 400 codes apply while the allowlist is on. `ip_allowlist_would_lock_out` means the new list leaves out your address; add a range covering the address returned in `current_ip`. `ip_allowlist_cannot_remove_last_range` means the new list is empty; keep a range, or first turn the allowlist off in settings.